Core values come first, followed by the educator's role, students and goals: that is the order an educator requests when asking AI to turn an interview about their teaching into a brief document. The draft is not final until the educator has read it and corrected any errors, and it needs to be stored somewhere easy to find because it is reused and expanded throughout the course. This synthesis step produces the context document in Claude Academy's AI Fluency for K-12 Educators.